**My wrapper has always passed `temperature` on every call. I pointed it at `claude-sonnet-5-5` and now everything fails with a 400. What's going on?**

The `temperature` field is enough to cause that. A request to Claude Sonnet 5.5 that sets `temperature` comes back as a 400 error.

Swapping in another sampling parameter won't get you around it. `top_p` and `top_k` are rejected the same way, and setting any one of the three triggers the error.

Fix the wrapper so that it leaves `temperature`, `top_p` and `top_k` out of the request whenever the model is Claude Sonnet 5.5. Check shared defaults and config files as well as the call site, because a value injected there still counts as setting the parameter.